A maintainer of an open-source project wants to reject every contributed Model Context Protocol (MCP) tool whose name isn't lowercase words joined by dashes. A contributor who submitted `DATA_EXPORT_v2` asks whether the MCP naming proposal really demands that style.

It does not. SEP-986, created on 2025-07-16, acknowledged that lower-kebab-case (lowercase words joined by dashes) is common, but it allowed more because many tools and clients use uppercase letters, underscores, dots and slashes for namespacing or clarity. Its character set of a-z, A-Z, 0-9, `_`, `-`, `.` and `/` is based on patterns used in major clients such as VS Code and Claude, and it aligns with common conventions in programming and APIs. `DATA_EXPORT_v2` is one of its own valid examples.

SEP-986 is a Final, historical record; the current MCP specification and its changelog give the authoritative rules.